Getting past the build without a rejection does not show that every access rule for the Claude Office add-in is well formed. Rejection applies to a value that isn't valid JSON. A statement that parses but breaks the grammar, for example through a bad `effect` where only `"allow"` or `"deny"` is defined, draws a warning instead, one for each such statement. That split between rejecting and warning is how the claude-for-msft-365-install plugin's manifest build script checks the `access_policies` key, the add-in's list of allow/deny statements.